**If I hook Juro's MCP server up to Claude, can I actually draft and change documents there, and not just look things up?**

Yes, it goes beyond lookups. According to the Juro contracts listing in the Claude marketplace, Juro's MCP server lets you search and analyse contracts and build reports, and it also lets you create contracts from approved templates and edit and download documents. The listing says all of this happens without leaving Claude. Note the condition on creation: the listing describes new contracts as being made from approved templates.